**Q: I'm poking around the MeisterTask integration for Claude and care mostly about notes. What are the tools called for making, fetching, and browsing them?**

The MeisterTask MCP server, which links a MeisterTask workspace to an authorized AI assistant, groups its note tools under `mt_notes_`. MeisterTask's Claude marketplace listing shows `mt_notes_create` and `mt_notes_delete`, two retrieval tools named `mt_notes_get` and `mt_notes_batch_get`, and four list tools:

```
mt_notes_list
mt_notes_children_list
mt_notes_favorites_list
mt_notes_groups_list
```

That makes eight tools in this group. Comments and discussions on notes have their own tools under the same prefix, such as `mt_notes_comments_create` and `mt_notes_discussions_list`.